Writing a parser for a sailing club's assistant, a developer needs to know what comes back when Claude looks up a tool and then uses it. With the Claude API's tool search tool (Claude 4.5 and later models), the assistant content includes three block types, and text blocks can sit around them:

```json
{
  "role": "assistant",
  "content": [
    { "type": "server_tool_use", "id": "srvtoolu_01ABC123",
      "name": "tool_search_tool_regex", "input": { "pattern": "weather" } },
    { "type": "tool_search_tool_result", "tool_use_id": "srvtoolu_01ABC123",
      "content": { "type": "tool_search_tool_search_result",
        "tool_references": [{ "type": "tool_reference", "tool_name": "get_weather" }] } },
    { "type": "tool_use", "id": "toolu_01XYZ789", "name": "get_weather",
      "input": { "location": "San Francisco" } }
  ],
  "stop_reason": "tool_use"
}
```

`server_tool_use` is the search call, with an ID of the form `srvtoolu_...`. `tool_search_tool_result` holds what the search found. `tool_use` is the call to the discovered tool, and the response stops with `stop_reason: "tool_use"`. The app runs only that last call and returns its `tool_result`.